**Installed mid-conversation, not yet usable**

Halfway through a long Claude Code session on an infrastructure script, Samir installs the skill-creator plugin, which automates testing a skill with and without it enabled. The install summary ends with this line:

```text
Run /reload-plugins to apply.
```

Samir doesn't have to type that command. When the summary reports this, Claude Code runs the reload for him.

One case still needs his action. If the reload warns that his next message would re-read the conversation, he runs the forced form to make the plugin's skills available in the current session:

```text
/reload-plugins --force
```

After that he can ask Claude to evaluate one of his skills, the `SKILL.md` instruction files that extend Claude Code, with a request such as `evaluate my summarize-changes skill with skill-creator`.